**Briefing for plant leadership: what to expect from Chain 5**

*Subject.* `supplier-escape-to-alternate-source` is Chain 5 of the Claude for Manufacturing plugin. It runs `ncr-writeup`, `root-cause-capa` and `supplier-quote-request` in sequence, so that a defect caused by a supplier leads to a request for quote (RFQ) for an alternate source. An escape means that suspect parts are at or past a customer.

*What improves.* The chain compresses the dead time that passes before anyone starts sourcing.

*What does not improve.* Requalification lead time is unchanged. Sample parts, first article inspection and PPAP (the production part approval process) set how long it takes to qualify an alternate, and the skill makes no claim to shorten them.

*Who owns the numbers.* `ncr-writeup` owns escape response time. The second metric, time from escape to alternate-source RFQ issued, comes in two segments. Detection and investigation belong to `ncr-writeup` and `root-cause-capa`, while the sourcing handoff belongs to `supplier-quote-request`.

*System dependencies.* The chain runs without the ERP. If NetSuite or Infor M3 is not available, Claude gathers the demand picture and vendor list from documents or asks for them, and the package discloses which it did. If the quality document library is not available, the recurrence check returns the words "no searchable history available," so the gap is visible.

*A block to know about.* ITAR or export-controlled data triggers a blocking gate before the RFQ package is put together. The skill specifies "before assembly, not before sending."

*Status.* The plugin is a reference implementation, is not actively maintained or monitored, and is provided as is, without warranty.